By the tenth turn of a cached Claude API chat, a developer might wonder whether positions marked on earlier turns still count. They do, and this is why hits accumulate step by step as turns are appended. The usual prefix rule still applies: a change in the prompt invalidates everything after it. The behavior comes from how prompt caching treats earlier `cache_control` breakpoints in multi-turn conversations, which is to keep them valid as points to read from.